The platform lead at a game studio hears complaints that the warehouse feels busy and wants to see what is running in the project right now, with full detail.

BigQuery's `jobs.list` gives that view. According to the bigquery-api skill in claude-tag-plugins, it is `GET /projects/{p}/jobs`, and two of its parameters have fixed choices: `stateFilter` is `pending`, `running` or `done`, and `projection` is `minimal` or `full`.

```
GET /projects/{p}/jobs?stateFilter=running&projection=full
```

The call also accepts `allUsers`, `parentJobId`, the creation-time bounds `minCreationTime` and `maxCreationTime`, and the paging parameters `maxResults` and `pageToken`.

The filter values are lowercase, unlike the uppercase `PENDING`, `RUNNING` and `DONE` that `jobs.get` returns in `status.state`.